**Four Misconceptions About Events in Claude Managed Agents**

**"Sending a `system.message` swaps out the system prompt."** It does not. In Claude Managed Agents, the top-level prompt comes from the `system` field of the agent definition and stays where it is. A `system.message` event is appended to the session's system context as a turn with `role: "system"`, so the original prompt and the new text are both in effect.

**"The added context expires after one reply."** The content of a `system.message` is privileged system-level context, and it covers the turn it accompanies plus all turns that follow in that session. A constraint added at turn three still applies at turn thirty.

**"Every model in a multiagent setup has to support it."** Only the agent's primary model is checked, because the event lands on the primary thread and nowhere else. A subagent running Claude Sonnet 5 causes no rejection, even though Claude Sonnet 5 as the primary model would.

**"One event answers every waiting tool call."** There are two, and they do different jobs. When the agent calls a custom tool, the application returns the result with `user.custom_tool_result`. When a call has paused for approval, the application approves or denies it with `user.tool_confirmation`. Calls pause for approval under the `always_ask` setting, and also under `auto` in cases where the server reached no determination, so an application that uses `auto` still needs a way to send confirmations.